**`sandbox_egress_restricted` error code**

`sandbox_egress_restricted` is an error code that the Claude API's Update Service Account Workspace Member endpoint can return. It comes with HTTP status 403, and the code itself is found in the response body as the value of `error.details.error_code`. The endpoint, which changes a service account's role in a workspace, can also return the general HTTP errors that apply to any method.